**Q: Does Carvana have Claude Tag watching everything in real time, or is some of it scheduled?**

Some of it is scheduled. Anthropic's case study on Carvana, the online car retailer, says that not every issue needs to interrupt an engineer in real time. For that reason, some Carvana teams set Claude Tag, the Anthropic product that Carvana runs as an AI agent in its Slack channels, to work on an hourly schedule. Each hour it checks pipelines and feature flags, identifies problems, and initiates the appropriate follow-up. These checks catch failing pipelines and stale feature flags and start the fixes. The scheduled checks sit alongside Carvana's alert-driven use, in which Claude Tag begins investigating as soon as a production monitoring warning shows up in Slack.